**Adding my KMS key in the Claude Console**

*I'm signed in to the Claude Console through AWS and can't find anywhere to enter my encryption key. Where is it?*

Look on the **Data retention** page. For customer-managed encryption keys (CMEK) on Claude Platform on AWS, it has an **Encryption keys** area. If you don't see it, choose **Organization** in the dropdown menu at the top of the page. From there:

1. Click **Add key** and type a **Display name**.
2. In the **KMS key ARN** field, pick your AWS KMS key.
3. When the key is missing from the list, click **Enter ARN manually** and paste its ARN.
4. Click **Add**.

Picking from the list is optional and needs `kms:ListKeys` and `kms:DescribeKey` on your IAM principal. Attaching the key to a workspace is a separate step.